**Worked example: recovering a session after a memory store mount failure**

A team adds a Linux host to its self-hosted Claude Managed Agents (beta) environment. A worker there claims a session that has a memory store attached. Shortly afterward the session shows `idle` with the stop reason `requires_action`, and its events include no error.

**Step 1: read the worker log.** A worker that fails to mount a store at claim time logs the reason and fails the work item, and the session emits no error event. The log holds these two phrases:

```
cannot create the memory store's folder
the worker host must make this mount path writable
```

**Step 2: fix the host.** The messages mean that the user running the worker is unable to create directories under `/mnt/memory`. The team creates `/mnt/memory` and uses `chown` to give it to that user. A macOS host would follow its own preparation procedure instead.

**Step 3: requeue the work.** With the cause fixed, the team sends the session a `user.interrupt` event. This puts the session's work back in the queue, and whichever worker claims it next attempts the mount again.

**A variation.** Suppose the log had said `something already exists at the memory store's path`. Then either another session on that filesystem holds the path, or a worker killed before teardown left the directory there. The team would check for a worker still running a session on that path. If one exists, the directory stays, and that worker removes it on finishing. If not, they delete the directory named in the log line, which loses its unsynced edits.